# Questions and Answers: Where "AI's impact and your discipline" Fits

**What is this lesson?**
"AI's impact and your discipline" belongs to the Claude Academy course on teaching AI Fluency. It combines a video, a list of key takeaways, and an exercise carried out in conversation with Claude.

**What does it examine?**
Its subject is the distinct way AI affects each discipline, traced across curriculum, pedagogy, and assessment.

**Does it present AI Fluency as a substitute for knowing a subject?**
No. One of its key takeaways is that AI Fluency amplifies rather than replaces disciplinary expertise.

**How does the exercise address the human role?**
In "Exploring AI's Impact on Your Curriculum", the educator takes up three related topics with Claude. The first is which human skills grow even more crucial once AI handles routine work. The second is where in the field human-AI collaboration could add the most value. The third is which new competencies students need in order to work effectively with AI in that discipline. A history teacher and a chemistry teacher would each pursue these topics for their own subject.

**What comes afterward?**
The next lesson in the course focuses on applying disciplinary knowledge to make the AI Fluency Framework specific to the educator's field.

**Is the next lesson also done alone with Claude?**
It involves other people. Educators work with colleagues to develop discipline-specific applications of the 4Ds, whereas the exercise in "AI's impact and your discipline" takes the form of a conversation with Claude.